**Placement rule for mid-conversation `role: "system"` messages**

A mid-conversation `role: "system"` message is a system instruction appended inside the Claude API's `messages` array. It has two legal positions: directly after a user message, or directly after an assistant message that ends in a server-tool result. Any other position returns a 400. That error concerns placement. It is separate from a preserved-thinking binding failure, which occurs on models such as Claude Fable 5.2 when a `thinking` block no longer matches the conversation sent before it.

```text
user                                     -> system   accepted
assistant ending in server-tool result   -> system   accepted
anything else                            -> system   400
```